**Q: New iPhone arrives tomorrow. Do I have to ask Claude to rebuild all my custom widgets from scratch?**

No rebuilding is needed. Home Screen widgets made with Claude for iOS (beta on Pro, Max, and Ultra) come back when you open the Claude app on the new device. The same happens after you reinstall the app or sign in again.

What doesn't return is the data you entered. Counts, streaks, and lists were saved on the old device only, so they're gone. You may also need to add the widgets to the Home Screen again and tap "Allow" again in the Claude app, the step that grants access to a connected app, your location, Claude, or an outside website. The new phone needs iOS 26.4 or later.